Mei-Ling, a front-end developer, works in Claude Code's fullscreen mode with a development server running behind the conversation. More than once she quit Claude Code and later found the server still alive and holding its port.

That could happen in earlier versions: in fullscreen mode, background commands could be left running after exit. Claude Code 2.1.300 changed how exit handles them. Background commands are asked to stop, and any that are still running 1.5 seconds after that request are force-killed.

After updating, Mei-Ling can exit normally and her server will either stop when asked or be killed once the 1.5 seconds pass. A background command that needs longer than that to shut down will be cut off, so she should stop such a command herself before exiting.